**Which tokenizer package from npm or PyPI gives a trustworthy Claude estimate? I've been comparing `gpt-tokenizer` and `tiktoken`.**

Neither of those. An estimate from `tiktoken`, `gpt-tokenizer` or any similar tokenizer is wrong for Claude. `tiktoken`, which is OpenAI's tokenizer, undercounts Claude tokens by roughly 15-20% on typical text and by much more on code or non-English input. For an accurate number, ask the Claude API itself through its `count_tokens` endpoint, `POST /v1/messages/count_tokens`. The Anthropic Python SDK calls it with `client.messages.count_tokens`, and the TypeScript SDK with `client.messages.countTokens`. Whichever you choose, send the model ID you'll run inference with, because each count applies to a specific model.